# Decision guide: planning a company-wide Claude Code plugin rollout

Three parties take part when a Claude Code plugin goes out to a whole company: the owner of the marketplace (the `marketplace.json` catalog that lists the plugin), an administrator who controls managed settings, and each person who uses Claude Code. Three questions settle who does what.

**1. What does the owner always do?**
The owner keeps the catalog in a repository that only the company can read, sends out the add command for that host, and tells people what they need on their machines.

**2. Is an administrator available?**

- *Yes.* The administrator registers the marketplace with `extraKnownMarketplaces`, turns its plugins on for everyone with `enabledPlugins`, and sets `autoUpdate`, all in managed settings.
- *No.* The rollout still works. Each person runs the marketplace add command and the plugin install command themselves.

In either case, a person who gets plugins from a private git repository needs read access to it, with credentials already stored on their machine.

**3. Does everyone have a git-host account?**
For people who don't, choose one of three paths:

| Path | How it avoids the account |
| :- | :- |
| Entry sources that need no git account | An `archive` zip downloaded over HTTPS or a public git repository, listed in a marketplace served as a `marketplace.json` URL or from a shared directory |
| A pre-populated plugins directory | The method used to seed containers and CI also serves these users |
| claude.ai organization settings (Team or Enterprise plan) | Organization sync reads the repository through the organization's GitHub or GitLab connection, so users' git credentials aren't involved |

On the first path, an entry that points at a private `github` repository still fails at install for these users.